Whether a Python program already talks to the Claude API under version `2026-10-21` can be read from the release number of its client library. Print the number at runtime:

```python
import anthropic

print(anthropic.__version__)
```

A result lower than 2.0.0 means the program is not using `2026-10-21`. The Anthropic Python SDK first adopted that API version in release 2.0.0, so an older install needs a major upgrade to reach it.